A plant's systems analyst has been asked what happens when a supplier's reply arrives half filled in, and which step of the workflow deals with the gaps. The answer is written in the supplier-bid contract, `shared/contracts/supplier-bid.md`, part of the claude-for-manufacturing plugin in Anthropic's claude-plugins-official repository. A contract there defines the record shape that one skill emits and another consumes.

This contract sets missing-data behavior for two consumers. One is the bid comparison at step 12 of the `supplier-quote-request` skill. The other is the outside-processing line in the `quote-build` skill, where an awarded bid becomes a sourced cost. Each consumer has its own table of situations and responses. Both start from the same recording rule: a field the supplier did not supply is null and listed in `fields_missing`, never zero and never a default.